**Reading a local session's transcript**

A local session's transcript arrives oldest-first by default when read through Anthropic's Compliance API at `GET /v1/compliance/apps/sessions/local/{local_session_id}/messages`, the Retrieve local session messages endpoint. The session itself is fetched with `GET /v1/compliance/apps/sessions/local/{local_session_id}`, named Retrieve a local session. To see which local sessions exist across the organizations the key is allowed to read, a caller uses `GET /v1/compliance/apps/sessions/local`, named List local sessions.